# A pairing session on the Python SDK and an old gateway

Two developers had just installed `anthropic` 2.0.0, the Python SDK release for API version `2026-10-21`, in a project whose requests pass through a gateway that reads `X-Api-Key`.

**Noor:** The gateway no longer finds our key. Did the `api_key` argument stop working?

**Felix:** It works, but it goes out as `Authorization: Bearer <key>`, in the header `auth_token` already uses. That holds for `api_key` and `ANTHROPIC_API_KEY` on `Anthropic` and `AsyncAnthropic`, and for `api_key` and `ANTHROPIC_AWS_API_KEY` on `AnthropicAWS`.

**Noor:** Every client class, then?

**Felix:** Two are unchanged. `AnthropicFoundry` keeps sending `x-api-key`, and `AnthropicBedrockMantle` was sending a bearer token before.

**Noor:** What are our options?

**Felix:** Change the gateway to use `Authorization`, or send the key in `X-Api-Key` ourselves. For the second, we give the HTTP client an `auth` function, which receives an `httpx2.Request` and returns one:

```python
import httpx2
from anthropic import Anthropic, DefaultHttpxClient


def send_x_api_key(request: httpx2.Request) -> httpx2.Request:
    if request.headers.get("Authorization") == f"Bearer {api_key}":
        del request.headers["Authorization"]
        request.headers["X-Api-Key"] = api_key
    return request


client = Anthropic(api_key=api_key, http_client=DefaultHttpxClient(auth=send_x_api_key))
```

**Noor:** If a call is retried, does the second attempt fall back to the bearer form?

**Felix:** No. The function runs on each request the client sends, and retries count.

**Noor:** Our batch script uses `AsyncAnthropic`.

**Felix:** It takes the very same function, passed as `http_client=DefaultAsyncHttpxClient(auth=send_x_api_key)`.